**A pairing session on refusal retries in PHP**

Two developers are adapting an application that uses the Anthropic PHP SDK to a provider other than the first-party Claude API. The topic is refusal fallback: retrying a refused request on a second model.

**Mara:** Our existing code uses the server-side `fallbacks` parameter. Do we keep it?

**Tomas:** Wherever the provider supports it, yes. On a provider with no server-side support, the SDK can do the retrying on the client side with `RefusalFallbackMiddleware`.

**Mara:** How is that wired in?

**Tomas:** It goes into the `requestOptions` that the client is given. The value looks like this:

```php
use Anthropic\Lib\Middleware\RefusalFallbackMiddleware;

$requestOptions = [
    'middleware' => [
        new RefusalFallbackMiddleware([['model' => 'claude-opus-4-8']]),
    ],
];
```

Once the client has that, the SDK retries refused `->beta->messages` calls for us.

**Mara:** My editor can't find the class under `Anthropic\Messages`.

**Tomas:** It's in `Anthropic\Lib\Middleware`. So is its companion, `BetaFallbackState`, the per-conversation state object.

**Mara:** And I paste `claude-opus-4-8` in as written?

**Tomas:** Only if the provider spells the ID that way. The middleware has to receive the model ID of the provider that this client talks to, so check it first.

**Mara:** Suppose we end up on Amazon Bedrock or Microsoft Foundry.

**Tomas:** Those are the exceptions. With `MantleClient` for Bedrock and `Foundry\Client` for Foundry, we write the retry ourselves. Through at least SDK version 1.22.0, neither client has `->beta`, and `->beta->messages` calls are what the middleware retries. Remember too that Claude Fable 5.2 isn't available on `MantleClient`.

**Mara:** That makes three cases: the parameter where the server supports it, the middleware where it doesn't, and our own code on those two clients.